Unified Claude in Claude Desktop puts chat and Claude Cowork behind one message box, and it keeps earlier work in view. Chats and Cowork tasks from before remain in the sidebar when unified Claude is on. Anthropic noted this in the Claude changelog entry that made unified Claude the default in current Claude Desktop versions for organizations on Amazon Bedrock, Google Cloud, or Microsoft Foundry.